Will a big backlog job starve the live product? A fitness app's coach feature answers members in real time through Claude's Messages API. The team also wants Claude to rewrite 60,000 exercise descriptions, and the developer has been trickling them out at 3 a.m. to leave the coach's rate limits free.

The Message Batches API removes that conflict. It processes Messages requests asynchronously in bulk, and using it does not affect rate limits in the Messages API, so the rewrite can be submitted during the day.

Batches have limits of their own, of two kinds. One is based on HTTP requests made to the Message Batches API. The other caps the number of requests still in need of processing. The developer plans the rewrite against those two limits, and allows up to 24 hours for a batch to process.